An online bookshop keeps its storefront and its order API in separate GitHub repositories. Renaming a checkout field touches both, and the developer has been running her agent twice, once per codebase. A single Claude Managed Agents (beta) session can mount several repositories. The `resources` array lists what is attached to the session, and it accepts multiple `github_repository` entries, each with its own `url`, `mount_path` and `authorization_token`. In PHP:

```php
$resources = [
    [
        'type' => 'github_repository',
        'url' => 'https://github.com/org/frontend',
        'mount_path' => '/workspace/frontend',
        'authorization_token' => 'ghp_your_github_token',
    ],
    [
        'type' => 'github_repository',
        'url' => 'https://github.com/org/backend',
        'mount_path' => '/workspace/backend',
        'authorization_token' => 'ghp_your_github_token',
    ],
];
```

She passes `resources: $resources` to `$client->beta->sessions->create`. The storefront is then mounted at `/workspace/frontend` and the API at `/workspace/backend` in the same session.